**Q: I'm drafting a protocol and want to know what similar studies measured. Do I have to feed Claude one trial at a time through the ClinicalTrials.gov connector?**

No. The connector's `analyze_endpoints` tool compares outcome measures (endpoints) in two modes. Single-trial analysis returns all endpoints for one NCT ID, the identifier of a registered trial. Aggregate analysis identifies common endpoint patterns across multiple trials in a therapeutic area.

Aggregate mode fits your need, since it shows the standard measures in a disease area and supports protocol design benchmarking. Try a prompt such as:

```
What are the most common primary endpoints used in Phase 3 diabetes trials?
```

Single-trial mode fits when you want every endpoint of one precedent study.